Public clients send no credential when they use signing in with Claude (beta). As a result, they skip Step 3 of setup, client authentication, in which a confidential client configures a client secret or a signed JWT. The type suits desktop, mobile, and CLI apps that have no back end, meaning no server that you run. Browser-only apps are the exception among apps without servers: they add a back end and become confidential clients.